**Leaving a map for whoever maintains a command**

Someone who inherits a Claude Code slash command has to learn which lines do what, which tools it depends on, how it performs, how it is secured and tested, what work is still planned and which files relate to it. A single HTML comment in the command file can cover all of these under the following labels:

```
CODE STRUCTURE:
DEPENDENCIES:
PERFORMANCE:
SECURITY CONSIDERATIONS:
TESTING:
FUTURE IMPROVEMENTS:
RELATED FILES:
```

The plugin-dev plugin's command-development skill, in anthropics/claude-plugins-official, presents this template under the name MAINTENANCE NOTES.